**Who enforces which rule in a commerce-agents deployment**

Questions such as who is eligible, what something costs, what is in stock and how many units are allowed are separate from questions of provenance and caps, and the reference architecture in anthropics/commerce-agents handles the two groups in different places. Provenance and caps are checked by the gates. Rules on eligibility, pricing, inventory and quantity are enforced in the class the deployment implements for its role, `StorefrontBackend` or `MerchantBackend`.